Grant writers at a nonprofit need very long drafts, so their tool's developer overrides the output length on the backup model's settings. The field name is accepted, yet the Claude API returns a 400 `invalid_request_error` in this form:

```text
the effective fallback request for '{entry}' is invalid with `fallbacks[].{field}` overridden: {reason}
```

The tool uses server-side fallback, a beta (header `server-side-fallback-2026-07-01`) that retries a refused request on a model listed in `fallbacks`. Each entry can override settings such as `max_tokens`, `speed` or `thinking`. The effective request is the original request with the entry's settings applied, and this error means that it isn't valid for that fallback model.

The message holds what the developer needs: `{entry}` identifies the fallback, `{field}` names the override, and `{reason}` explains the problem. The developer changes that field on the entry as `{reason}` says.